A customer support supervisor suspects that some requests have slipped through and been forgotten in an old inbox, but nobody can say how many. Freedom Forever found its own answer by running a backfill, which means running its permit email agent over messages that had already arrived. The agent, built on Claude Agent SDK, found emails that had been sitting unprocessed for an average of three weeks. They affected a couple dozen customers who were waiting for action on permits that would let their solar installations proceed. The agent identified these cases and moved the projects forward, clearing a backlog that the team hadn't fully grasped. Anthropic's case study on the residential solar installer calls this the real discovery of the deployment.